A developer at a logistics company maintains a nightly job that copies team groupings from Claude into an internal staff directory. One morning a lookup that worked last week fails with `Group not found.` and nothing more.

This is how the Claude Compliance API's organization, role, and group endpoints report an unreadable ID. They return a 404 with type `not_found_error` when the path ID (`org_uuid`, `role_id`, or `group_id`) does not exist or no longer belongs to a tree the calling key can read. An ID that once worked can stop working, because roles and groups can be deleted and organizations can be unlinked from the parent tree.

The role and group messages are generic: `Role not found.` and `Group not found.` Only the organization message names the ID:

```text
The "ce86b5f3-7c16-48b3-a9f3-e1d2c4b8a0f1" organization does not exist or the requester is not authorized to access it.
```